**I'm posting my Claude Platform OAuth code exchange to `api.anthropic.com`, same as my other Claude calls. Is that the wrong server?**

Yes. In Claude Platform OAuth (beta), all four OAuth endpoints are on `auth.claude.com`, and the code exchange goes to the token endpoint:

| Purpose | URL |
| --- | --- |
| Token | `https://auth.claude.com/v1/oauth/token` |
| Pushed authorization request (PAR) | `https://auth.claude.com/v1/oauth/par` |
| Revocation | `https://auth.claude.com/v1/oauth/revoke` |
| Authorization (the approval page) | `https://auth.claude.com/oauth/authorize` |

Watch the paths: the approval page is the only one without `/v1`. You still call the Claude API at `https://api.anthropic.com` in this integration, for user profile requests and for requests that bill a customer.